A law firm's administrator, Rosa, distributes plugins from two catalogs, one for the whole firm and one maintained by a practice group. She worries that someone editing one catalog might change its name, and that it could then take the other's place without anyone noticing.

In Claude Desktop on 3P, the `expectedName` field of a plugin marketplace entry guards against this. Each marketplace declares a `name` in its `marketplace.json` file. When the entry sets `expectedName`, Claude Desktop rejects the fetch unless that `name` matches exactly, so a renamed marketplace can't silently replace another.

```json
{
  "source": "github",
  "repo": "acme-corp/claude-plugins",
  "expectedName": "acme-internal",
  "credentialKind": "userGit"
}
```

This entry accepts the catalog only while `marketplace.json` contains `"name": "acme-internal"`. If Rosa renames a marketplace on purpose, she changes `expectedName` to the new name as well.